A solar installer's quoting tool asks Claude, through the Claude API, how many panels a roof needs. One estimate comes back at roughly double what the crew expected, and the final answer gives no hint why. The developer's workaround so far has been rewording the prompt at random.

Chain-of-thought verification gives a more direct route. Use thinking with this setting:

```text
display: "summarized"
```

When an answer looks wrong, read the `thinking` blocks in the response. They hold a summary of Claude's reasoning, and reviewing it can reveal faulty logic or a bad assumption. For the roof, the developer might find that a monthly usage figure was treated as a weekly one, which shows what the prompt should state more clearly.

Reviewing reasoning helps reduce hallucinations but cannot remove them all, so an estimate a customer will pay for still needs a human check.